**Which rate-limit tier does a fresh Claude Platform on AWS organization get, and can it be raised?**

A new Claude Platform on AWS organization is placed on the Start tier. Since signing up always creates a new organization, this applies to long-time Anthropic customers who are migrating as well as to newcomers.

Higher limits are available by request, and you make that request in the Claude Console. Anthropic, not AWS, manages rate limits and quotas on this platform. Check your rate limits before shifting production traffic: compare the Start tier limits with the load you intend to move, and ask for an increase first if they fall short.